# Troubleshooting: 400 errors after switching from Claude Opus 5 to Claude Fable 5.2

**Symptom:** Messages API requests that worked with `claude-opus-5` return a 400 error once the model is `claude-fable-5-2`. Check these five causes.

**The request turns thinking off.** Claude Opus 5 allows `thinking: {type: "disabled"}` when effort is `high` or lower. Claude Fable 5.2 always runs adaptive thinking, in which the model decides when and how much to think, and it rejects the setting at every effort level. Delete the field and lower the effort level to spend fewer tokens.

**The request forces a tool.** A `tool_choice` of `any` or `tool` is valid on Claude Opus 5 and rejected on Claude Fable 5.2. Use `auto` with an explicit instruction and `strict: true` tools, or use JSON outputs. Organizations with customer-managed encryption keys have neither strict tools nor JSON outputs on Claude Fable 5.2, and validate tool input in code instead.

**The tools include `computer_20251124`.** Claude Opus 5 takes this computer use tool with its beta header. Claude Fable 5.2 refuses it on all platforms apart from Amazon Bedrock. Switch to `computer_toolset_20260801` and adapt the agent loop.

**The history changed between requests.** Editing earlier messages, rebuilding `system` or `tools`, or compacting on the client makes the thinking blocks after the change invalid. Claude Fable 5.2 returns the error when such a block is sent back, unless `prefix_mismatch_behavior` is `"drop_block"`, in which case the API drops it.

**The workspace lacks 30-day data retention.** Claude Fable 5.2 requires it. On the Claude API, an organization or workspace without it gets a 400 `invalid_request_error`. Claude Opus 5 runs under a legacy zero data retention (Legacy ZDR) arrangement, while Claude Fable 5.2 does so only if Anthropic expressly authorizes it.